Microsoft.Extensions.AI `IChatClient` integration and Managed Agents are two capabilities that Anthropic's official C# SDK for the Claude API supports in addition to tool use through the Messages API. The `IChatClient` integration includes function invocation. Managed Agents support in the C# SDK carries a beta label. Both capabilities are part of what the official SDK itself supports for C# developers.